**Patch files from the attack surface analysis**

A patch file is the form in which the attack surface analysis of the Claude Security plugin for Claude Code delivers each proposed change. The user applies it when they choose. No patch has been tested, so each one should be read before it is applied. The analysis also supplies a regression suite as a patch: that patch should go in first, and the suite should be run both before and after applying the patches that it tests.